A backend developer on a Max plan hands Claude Duet a research job on a site with no connector, then looks for two controls she expects: a dropdown for picking a model and a live view of the page being browsed. Neither exists during the research preview. Claude Duet runs on Claude Opus 5.5, offers no choice of model, and decides for itself how much effort a job needs.

For sites without a connector, Claude Duet uses its own browser in the cloud, and she can't watch it work there or take the browser over. What she can do is describe the job clearly and check the **Tasks** tab, which shows what Claude Duet is working on and highlights the tasks that need her input.